Swagger, as listed in the Claude marketplace on claude.com, includes three table-of-contents tools and two document tools. The table-of-contents tools are `create_table_of_contents`, `list_table_of_contents` and `delete_table_of_contents`. The document tools are `get_document` and `update_document`. These five appear in the listing's tool list after the tools for portals and portal products and before the tools for APIs.